# Choosing how to block a connector: set a block, or deny with `block`

The Connectors API of the Claude API offers two routes to a Connector Request Block, the object that stops an organization's members from asking for a directory connector. One route is the Set Connector Request Block endpoint, `POST /v1/organizations/connector_request_blocks/{directory_connector_id}`. The other is to deny the connector's Connector Request with `block`. Three questions settle the choice.

**Can the organization use the Connectors API at all?** The API is in beta and open only to Claude Enterprise organizations. A Claude Platform (Claude Console) organization cannot use it, and neither can an organization with HIPAA readiness enabled.

**Does the connector directory list the connector and show it to the organization?** If it does, use Set Connector Request Block. The endpoint blocks the connector whether or not any member asked for it, so it suits a listing that nobody has requested. If the directory no longer shows the connector, the endpoint returns `404`, and the way to block it is to deny its Connector Request with `block`.

**Did an earlier attempt stop partway?** A `503` with the error code `block_not_recorded` from Set Connector Request Block means that all waiting members were denied while the block went unrecorded. Repeating the call completes it. The exception is a connector that the directory stopped showing between the attempts. The repeat then returns `404`, and denying the Connector Request with `block` sets the block.

Calls to Set Connector Request Block need the header `anthropic-beta: ce-connectors-2026-09-16`. A missing header also produces `404`, so confirm it before switching routes.